**The `keybindingFlavor` setting in Claude Code**

`keybindingFlavor` selects how editing keys behave in the Claude Code prompt. Version 2.1.238 (August 20, 2026) added it with the default `"classic"`, which left behavior unchanged, and the value `"readline"`, under which Ctrl+W deletes back to the previous whitespace as in Bash.

```
keybindingFlavor: "readline"
```

Version 2.1.239 (August 21, 2026) extended `"readline"` to word keys. Alt+F and Ctrl/Option+→ stop at the end of the word, Alt+D deletes to that point (Ctrl+Y pastes it back), and punctuation separates words.